Noor, a platform engineer at a publishing house, pinned Claude Code to a custom deployment name on Microsoft Foundry and needs to tell it which reasoning features the model has. She doesn't want to guess the spellings.

The `_SUPPORTED_CAPABILITIES` variables, such as `ANTHROPIC_DEFAULT_OPUS_MODEL_SUPPORTED_CAPABILITIES`, take a comma-separated list of these values on third-party providers:

| Value | Enables |
| - | - |
| `effort` | Effort levels and the `/effort` command |
| `xhigh_effort` | The `xhigh` effort level |
| `max_effort` | The `max` effort level |
| `thinking` | Extended thinking |
| `adaptive_thinking` | Adaptive reasoning that allocates thinking by task complexity |
| `interleaved_thinking` | Thinking between tool calls |

```bash
export ANTHROPIC_DEFAULT_OPUS_MODEL_SUPPORTED_CAPABILITIES='effort,max_effort,thinking,adaptive_thinking'
```

Noor lists what her model actually supports and includes all of it, because Claude Code disables any unlisted capability for that pinned model once the variable is set.